Paging through beta file listings in Go once relied on `HasMore`, `FirstID` and `LastID` alongside `Data` in `pagination.Page[BetaFileMetadata]`, with `BeforeID` and `AfterID` as request parameters. Anthropic Go SDK release 1.68.0, dated 2026-08-27, replaced that scheme. Pages came back with `Data` and `NextPage`, and `BetaFileListParams` switched to `Page` and `IDs`. The new result type of `client.Beta.Files.List()` was `pagination.PageCursor[BetaFileMetadata]`, and the matching type for `ListAutoPaging()` was `pagination.PageCursorAutoPager[BetaFileMetadata]`.